The migration runbook at a library-catalog software firm ends with "delete what was replaced." The firm has just moved its retained Claude prompts and responses to a new bucket, and one client, a university press, has asked to have its self-held key removed from its account.

Deleting is wrong in both cases. The firm runs Enterprise Frontier Safeguards (EFS, in beta) on Claude Models on Google Cloud (Google managed), and Anthropic still needs an old key or bucket for the data already stored. A platform that replaces its own EFS key or bucket must keep the old one working until it expires. The same need applies to keys and buckets on an end customer's user profile: after one is replaced, removed, or turned off through the data controls API (beta), its holder, here the press, must keep it working in Google Cloud.